`efs_edc_20261119` is the key in a Claude API user profile's `policy_attestations` that marks an end customer as eligible for zero data retention (ZDR). Setting it to `null` removes the mark. The update needs the beta that marking uses, `platform-efs-attestation-2026-11-05`. Stop sending the end customer's requests with ZDR beforehand. In the Python SDK, `null` is written `None`:

```python
client = anthropic.Anthropic()

profile = client.beta.user_profiles.update(
    "uprof_011CZkZCu8hGbp5mYRQgUmz9",
    policy_attestations={"efs_edc_20261119": None},
    betas=["platform-efs-attestation-2026-11-05"],
)

print(profile.policy_attestations)
```

The key is absent from `policy_attestations` in the response.